# Why conversation history must only grow on Claude Sonnet 5.6

Many applications treat their stored conversation as a document to be tidied. They rewrite the system prompt, adjust tool definitions or reword an old message before the next Messages API call. Claude Sonnet 5.6 constrains this habit through the *prefix check*.

The prefix of a thinking block is everything that precedes it: the system prompt, the tools and every earlier message. Whenever a client sends a thinking block back, the API verifies that this prefix is unchanged. By default, a mismatch produces a 400 error saying that the block is "bound to a different conversation".

Success on an older model proves little here. Claude Sonnet 5, Sonnet 4.6, Sonnet 4.5, Sonnet 4 and Haiku 4.5 never run the check, while Claude Sonnet 5.5 and Haiku 5.5 might accept a request that Claude Sonnet 5.6 refuses. The remedy is to make conversations *append-only* before the switch, meaning that new turns are added and existing content is left alone.

The preparation has four parts. Developers first inspect their code for edits; when a product such as the Claude Agent SDK manages the history, there might be nothing to change. They then replace each edit they found. Instructions or tools, for instance, can be changed without an edit. Third, if an MCP server's tool list can change, they pin that list. Finally, they test against Claude Sonnet 5.6 itself.

That last test must run outside a batch. A batch item that fails the prefix check returns no error by default, and the API can drop its failing thinking blocks, so an edited history can pass through a batch unnoticed.